# Bash and PowerShell side by side for the MCP tunnels quickstart

A team that has both macOS or Linux machines and Windows machines can run the same local stack for MCP tunnels on Claude Platform (research preview), the feature that exposes a private MCP server to Claude. This table compares the commands for writing the proxy config and Compose file and for starting the stack.

| Task | macOS / Linux | Windows PowerShell |
|---|---|---|
| Write `config/mcp-proxy.yaml` | `cat > ... <<EOF` | `@"..."@` here-string |
| Write `docker-compose.yaml` | `cat > ... <<'EOF'` | `@'...'@` here-string |
| Refer to the tunnel domain | `${TUNNEL_DOMAIN}` | `$env:TUNNEL_DOMAIN` |
| Start the stack | `docker compose up -d` | `docker compose up -d` |
| Filter the logs | `grep` | `Select-String` |

A here-string is a multi-line block of text. On Windows, each one is piped to `Set-Content -NoNewline -Encoding ascii -Path <file>`. The proxy config is the file that contains the domain variable:

```powershell
@"
listen_addr: ":8080"
tunnel_domain: $env:TUNNEL_DOMAIN
tls:
  cert_file: /data/tls.crt
  key_file: /data/tls.key
routes:
  echo: http://hello-mcp:9000
"@ | Set-Content -NoNewline -Encoding ascii -Path config/mcp-proxy.yaml
```

Both platforms produce the same four top-level keys. `listen_addr` puts the proxy on port 8080, `tunnel_domain` holds the domain copied from the Claude Console, `tls` names the certificate and key files, and `routes` lists the upstream MCP servers.

Once both files exist, Windows users start and inspect the stack this way:

```powershell
docker compose up -d
docker compose logs mcp-proxy | Select-String "route configured"
docker compose logs cloudflared | Select-String "Registered tunnel connection"
```

On macOS or Linux, the last two lines end in `grep "route configured"` and `grep "Registered tunnel connection"`.